A finance analyst at a travel-booking startup approved a token spend for the first scoring run of their multi-agent assistant. Now he wants to know whether the run cost what he was told, and which tasks failed and why.

The single agent loop kit (anthropics/single-agent-loop-kit on GitHub) puts those answers in the Found part of the check-in that closes Step 1: Baseline. The baseline is the unchanged system scored on the eval. Found reports the score, the latency, and the model calls and tokens per task. It also sets the tokens the run actually used against the estimate given beforehand, which is the comparison the analyst wants. Every failing task appears as well, each with its cause taken from the trace and stated in one line. He can see the spend and the failures in the same message without opening the results folder.